**Outreach with no email account connected**

Many business owners would rather send prospect emails from their own mail client, so ready-to-paste copy serves them fully. On that reasoning, a missing mail connector doesn't stop Claude from finishing the job: it writes the messages, formats them for pasting wherever the owner likes, and regards the result as complete rather than second-best. This draft-only behavior is defined by the outreach-composer skill in Anthropic's small-business plugin.